The prototype at a board game publisher works, but too late to matter. It reviews what staff sent to Claude, matches each message against a list of banned patterns that the security team maintains, and raises a flag. By then Claude has already answered. The developer wants matching messages stopped at the door.

That job belongs to inference hooks, not the Compliance API. Inference hooks act inline: the organization runs an AI security server, and that server receives each governed prompt before inference, meaning before the model processes it. The server can deny the prompt in real time. The Compliance API cannot fill this role, because it retrieves records after the fact. The developer should move the pattern check onto the AI security server and keep Compliance API calls for looking back at what happened.